Two deployments share a cluster at a podcast network, and the second one, which links Claude to the ad-scheduling server, was given the name `ads-tunnel`. An engineer pastes a diagnostic command unchanged and wonders why it doesn't look at that deployment.

Troubleshooting commands for MCP tunnels in Claude Enterprise assume some defaults unless a step says otherwise. Helm commands use `values.yaml` and the name `mcp-tunnel`. An install with another install name puts that name in place of `mcp-tunnel` in every step and command, linked steps included. The setup log command therefore changes like this:

```bash
# default name
kubectl -n mcp-tunnel logs job/mcp-tunnel-setup
# install named ads-tunnel
kubectl -n ads-tunnel logs job/ads-tunnel-setup
```

Docker Compose commands run in the install's deployment directory. Installs managed with Argo CD or `kubectl apply`, Kustomize included, follow the Helm instructions wherever the tool has no instructions of its own.